Ibrahim operates the machines on which his company runs Claude Code sessions itself. A configuration file on them still lists a cloud provider from an old trial. He is planning an update and wants no surprise charges, and he also likes to read debug files after a shutdown.

Claude Code 2.1.340 made a breaking change to the self-hosted runner: sessions use the cloud provider and sign-in command in `managed-settings.json`, on the operator's cloud bill. The changelog says to delete any there that aren't wanted before updating. Ibrahim opens `managed-settings.json` first and removes the trial provider and any unwanted sign-in command.

His debug habit is affected too. Since 2.1.340, the runner's orchestrator deletes the files it wrote to `--debug-dir` when it exits, so he has to read or copy them before it exits.